An IT administrator at a logistics company keeps hearing the same complaint from developers: they copy pull request text into Claude by hand because the desktop app can't see their repositories. The company runs Claude Desktop on 3P, the third-party deployment of the app that administrators control through managed-configuration keys.

Claude Desktop on 3P bundles a GitHub connector, and the `managedMcpServers` key turns it on. The administrator adds an entry whose required `server` field is `github`. That field is set instead of a `transport`, because it names a built-in server with its own fields.

```json
{
  "name": "github",
  "server": "github"
}
```

In the in-app configuration window, this entry type is called **GitHub**. Older app versions drop a GitHub entry that has no `clientId`, so they need updating before an entry like this one goes out.